The developer of a warehouse inventory bot is sure that it sends "the same prompt" every time, yet Claude seems to process it from scratch on each call. Printed side by side, two requests look alike: the same instructions, the same stock data, roughly the same tools.

Prompt caching in the Claude API compares exact bytes of the rendered prompt prefix, so requests that only look alike don't match. Three small differences are worth hunting for:

- A timestamp, which differs whenever the clock moves.
- A reordered JSON key, where the stock data means the same thing but is serialized in another order.
- A different tool in the `tools` list.

Any one of these changes the bytes, and every `cache_control` breakpoint (the marker ending a cacheable prefix) at or after the change is invalidated. The developer should compare the two requests byte for byte and remove whichever difference appears.